"Do we have to rewrite everything?" asks the lead of an energy-comparison startup whose app reads photographed utility bills. The prompts were written for Claude Opus 4.8, include several tricks for coaxing numbers out of usage charts, and run at an effort level picked long ago.

A rewrite is not the starting point, because Claude Opus 5 performs well out of the box on existing Claude Opus 4.8 prompts. Two inherited items deserve a recheck:

1. **Effort defaults.** Effort controls how much the model thinks. If the value was carried over from a prior model, re-run an effort sweep, testing the levels against your own evals. On Claude Opus 5, `low` and `medium` produce strong quality at a fraction of the tokens and latency.
2. **Vision workarounds.** Re-validate prompt-side tricks tuned for earlier models. Claude Opus 5 is strong on charts and documents, so they might no longer be needed.